**Action instances**

An action instance in Anthropic's Email Agent Demo is an action template filled in with specific parameters. The template is a reusable TypeScript file that defines an email operation and the parameters it accepts. During a conversation, the agent creates an instance by providing values for those parameters. The instance then appears in the chat as a clickable button, and the user runs the operation by clicking it.